The Status section of the single loop plan (`PLAN.md`) in the as-tool run of the support-desk example in anthropics/single-agent-loop-kit is a checklist with two boxes. One covers the verdicts, meaning the decision about each agent, agreed with the person at the end of step 0. The other covers the main eval agreed and the baseline measured at the end of step 1. Both were ticked as agreed on 2026-10-09. The plan states its resume rule this way: "A new session picks up at the first unticked box here, then at the first unticked item in the worklist."